`max_retries=10` on the Python `anthropic.Anthropic` client raises the number of times the SDK retries a failed request. The SDK's default is 2. The higher value matters for async tools on the Claude Messages API, where an application answers a slow tool call with `status: "running"` and sends the final result later. With only 2 retries, a short API overload would end the loop while a tool call is still running.

```python
import anthropic

client = anthropic.Anthropic(max_retries=10)
```